The team-chat skill belongs to the Zoom plugin, a Claude plugin for planning, building and debugging Zoom integrations, kept in the partner-built section of Anthropic's knowledge-work-plugins GitHub repository. Its channel-management example names two typical uses of the Zoom Team Chat API. The first is listing the channels a user can see, so that the user can pick a destination. The second is creating channels, which the skill limits to cases where both the API and the account policy support it.